**Q: Cotality MCP server, `at-` tools. Which ones are there?**

There are three. Cotality's MCP server, listed in the Claude marketplace, includes these tools under the `at-` prefix:

```
at-get_property_analytics
at-get_property_climate_risk
at-get_property_roof_age
```

Going by their names, they retrieve property analytics, a property's climate risk and a property's roof age. Climate risk also appears among Cotality's example uses for the server, one of which is pulling climate risk scores for a portfolio from within Claude. The `at-` group accounts for three of the server's 21 listed tools, and the others fall under the `clip-`, `hazard-`, `pd-`, `pr-` and `pv-` prefixes.